The AWS MCP Server, the managed server that the Claude marketplace lists as "AWS MCP", provides nine tools for agents that access AWS through MCP. Each tool name begins with `aws` followed by three underscores. In alphabetical order, the tools are:

- `aws___call_aws`
- `aws___get_presigned_url`
- `aws___get_regional_availability`
- `aws___get_tasks`
- `aws___list_regions`
- `aws___read_documentation`
- `aws___retrieve_skill`
- `aws___run_script`
- `aws___search_documentation`